At what point does a recurring failure stop being the on-call engineer's problem? A print-on-demand marketplace asks this after its session-statistics job hits the same 503 on Monday, Tuesday and Wednesday despite correct retries.

For the Claude Compliance API's local session endpoints (local sessions run on users' machines), the threshold is recurrence across runs. That applies to all four 503 bodies: index unavailable, captured content, retention overrides and unreadable tags. The engineer should contact the company's Anthropic representative and include the `request-id` response header, so the job needs to log that header on each failure.

There is one exception. If "Captured content" errors recur for an organization whose customer-managed encryption key is unusable, the place to look is the key management service. Escalate only if the error continues while the key is usable.

To see whether a service-wide incident is under way, check status.anthropic.com.